**My Claude project tagging script logs any `404` and moves on to the next step. Is that fine for the call that lists tag keys too?**

That call needs different handling. Code that uses the Claude Admin API's project tag endpoints (beta header `ce-project-tags-2026-10-09`) should list the organization's tag keys at the start of each run:

```
GET https://api.anthropic.com/v1/organizations/apps/project_tag_keys
```

If this request returns a `404` error, stop the run instead of logging the error and continuing. Make List Project Tag Keys the first call in the script, check its status, and go on to add values or update project tags only after it passes that check.